After upgrading Claude Code, a systems programmer types the slash command he always used to switch on vim-style editing and finds it missing. His shortcut for tagging is gone as well, and he wants to look up which release changed what.

Both removals came with Claude Code 2.1.92 on April 4, 2026, which dropped `/vim` and `/tag`. Vim mode itself survived. He now toggles it by opening `/config` and changing Editor mode:

```
/config
```

For his last question, that version also reworked `/release-notes` into an interactive version picker, so he can run it and choose the version he wants to read about. Any personal cheat sheet that lists `/vim` or `/tag` is out of date from 2.1.92 onward.